The `browser_state` block is the content block in which an application reports open tabs to the Claude API's browser use tool (`browser_toolset_20260801`). The four tab-management member tools, `new_tab`, `switch_tab`, `close_tab` and `list_tabs`, return it on every success. On results of all other members, such as `navigate` or `left_click`, the block is optional. Send it there when the set of open tabs, the active tab, or a tab's title or URL changed, or when there are side effects to list in `state_changes`. Its `tabs` array always holds the full inventory of open tabs.